Halfway through a database migration, Noor's session in Code stops on the card `Your context window is full`. She works in Claude Desktop on third-party (3P) through her employer's LLM gateway, and she begins pasting the conversation into a text file in case she has to start over.

The copy isn't needed. The card means that compaction failed, which is the session's attempt to shorten the conversation by summarizing it, but the conversation isn't lost. After the administrator fixes the cause, her next message in the same session retries compaction.

Code also tries to recover before it shows anything. The session runs `/compact` itself, up to two times, before the card appears. If one run succeeds, Claude continues with no action from the user. Noor leaves the session open, waits for the fix, and sends her next message there.